`phoneDownloadRecordingFile` and `phoneDownloadRecordingTranscript` are two distinct download operations in the Zoom Phone API. The first downloads a phone recording and identifies it with a `fileId` path parameter. The second downloads a phone recording's transcript and identifies it with a `recordingId`. The partner-built Zoom plugin for Claude, in anthropics/knowledge-work-plugins, lists both under the Recordings tag of its Phone endpoint inventory.

```
GET /phone/recording/download/{fileId}                    phoneDownloadRecordingFile
GET /phone/recording_transcript/download/{recordingId}    phoneDownloadRecordingTranscript
```